Read-only status in the Claude Tag API isn't fixed when a credential is created. A Bundle credential that you added through the API can become read-only after someone makes a change in claude.ai. From then on the API, a beta for Claude Enterprise organizations only, can't rotate the credential's secret, because updates to a credential with `read_only` set to `true` return `400` with `credential_read_only`.